**Does deleting my EFS CloudFormation stack also remove the bucket? I typed my own `RoleDigest` and want a clean restart.**

No, deleting the stack leaves its bucket and KMS key behind. For Enterprise Frontier Safeguards (EFS, in beta) storage on Amazon S3, a changed `RoleDigest` can lead **Test setup** to report "Anthropic could not assume the verify role". Open the stack whose deploy succeeded and read **Created time** on **Stack info**. Follow these steps only if it's when you first deployed for this bucket:

1. Delete the stack.
2. Delete the unused bucket it left, and any failed stack with the name in the **Connect storage** dialog's command.
3. Run the dialog's command with the dialog's file.

Don't delete an older stack. If its `BucketName` output shows this bucket, run nothing more and contact your Anthropic account team at once.